**Q: Does Claude have any idea how much room it has left in a long conversation? I'm curious whether the model itself contributes anything to context management.**

Claude Sonnet 4.5 does, according to Anthropic's September 29, 2025 announcement. Anthropic said that model has built-in context awareness, meaning it tracks available tokens throughout conversations in order to manage context more effectively.

Anthropic described this awareness as enhancing both context management capabilities that it launched on the Claude Developer Platform that day. One is context editing, which automatically clears stale tool calls and results when token limits approach. The other is the memory tool, which lets Claude store and consult information in files outside the context window.